**New here. If I raise a concern with the MCP Governance Working Group and they agree with me, do the Core Maintainers have to act on it?**

They don't. The Model Context Protocol (MCP) Governance Working Group passes community concerns to the Core Maintainers by working group consensus, but that role is advisory and non-binding. You can raise a concern in the `#governance-wg` Discord channel or at the monthly working session. There is an area where the group's consensus does settle the matter: docs on onboarding and mentorship culture and practice. The working group adopts those autonomously, by consensus, with no Core Maintainer approval step.